**Two working options for a film-festival scheduler**

While building a screening scheduler for a film festival, a developer finds that the chosen Claude model accepts two styles of request. One names a fixed number of reasoning tokens, and the other names none. Both return good schedules, and the fixed number looks handy for keeping costs down.

The fixed-number style is extended thinking (`thinking.type: "enabled"` with `budget_tokens`). The other is adaptive thinking, where the type is `"adaptive"`. On any model that accepts both, pick adaptive thinking:

```python
thinking={"type": "adaptive"}
```

Cost control doesn't disappear with the budget. On those models, the effort setting governs reasoning depth and cost, so that is what to adjust. Extended thinking is a deprecated legacy feature: the Messages API lists it as deprecated on Claude Opus 4.6 and Claude Sonnet 4.6, and Claude 4.7 and later models refuse it with a 400 error.